# Decision guide: can this rule be enabled through the API?

To enable a workload identity federation rule for a workspace, the Claude API offers the beta Add Federation Rule Workspace endpoint, `POST /v1/organizations/federation_rules/{federation_rule_id}/workspaces`. It is called with an OAuth access token that has the `org:admin` scope. Three questions tell you in advance whether that call suits a given rule and workspace.

**Do the rule and the workspace both belong to your organization?** They must. A pairing in which either one sits in another organization falls outside what the endpoint allows.

**Has the rule been archived?** If so, the request is rejected with HTTP 400. Pick a rule that is not archived.

**What is the rule's `oauth_scope`?** This field of the rule decides whether an OAuth token is enough. Note that it differs from the `org:admin` scope, which belongs to the caller's token.

| Rule's `oauth_scope` | How to manage the rule |
|---|---|
| `workspace:developer` | An OAuth token can manage it |
| `workspace:inference` | An OAuth token can manage it |
| Any other scope | A Console session may be needed |

Take a rule in your organization that is not archived and has the scope `workspace:inference`. It passes all three questions, so you can send the POST with one of your organization's workspaces. If the same rule had some other scope, you should be ready to work from a Console session in place of the token.